**Q: If I remove a saved login from Claude, is Claude kicked out of that website? And can I get the login back?**

The answer to both is no. Selecting "Remove" in Settings > Capabilities > Saved logins deletes the password, the site, and the username from your saved logins, and that can't be undone. Removal doesn't sign Claude out of a site where it's already signed in, so an existing browser session can continue. To end that session, ask Claude to sign out, or take control of the browser and sign out yourself. This applies to saved logins, the beta feature that lets Claude sign in to websites for you, which is rolling out gradually on Pro, Max, and Ultra plans in the US.